**Q: We write to a memory store on Amazon Bedrock both through a memory tool and straight through the API. I assumed every memory version would show `session_actor` as its writer. Is that so?**

Not every version does, because the writer depends on how the write was made. In the beta Managed Agents API on Amazon Bedrock, `BetaManagedAgentsBedrockMemoryActor` records who wrote a memory version. A version written through a memory tool has a `session_actor` as its writer. A version written through the API has the caller as its writer, described with the same fields that `created_by` has on a memory store. In your setup, the memory tool's writes will appear as `session_actor`, and your direct API writes will identify whoever made the call.